A property-management assistant can't charge one landlord, and the account manager's instinct is to have the landlord approve all over again. Nobody has looked at what the failing request sends.

The error is `403` `user_profile_billing_not_authorized`, from Claude Platform OAuth linked billing (beta). It means that no connection, the record tying a customer's Claude organization to one of your user profiles, lets the request bill the profile it names. The response doesn't say why.

Check your own request first:

- It must name the user profile that this customer linked.
- It must authenticate as the operator service account of the app that they linked through, or with that connection's access token. Another of your apps' service accounts gets this error if the customer hasn't linked through that app.

If either is wrong, correct the request. A new connection doesn't help.